**Getting an Android User Into a Zoom Video SDK Session**

The partner-built Zoom plugin in Anthropic's `knowledge-work-plugins` GitHub repository is a Claude plugin for planning, building and debugging Zoom integrations. Among its Video SDK materials is an Android troubleshooting guide, stored at `partner-built/zoom-plugin/skills/video-sdk/android/troubleshooting/common-issues.md`. That guide treats four common issues: an invalid token or a failed join, local video or audio that does not start, remote tiles that do not update, and build problems after an SDK upgrade. The first two concern the local user's entry into a session and are the subject of this passage.

The first issue centers on the token, the credential that the app's backend issues for joining a session. When the token is invalid or the join fails, the guide directs attention to the backend: verify that it issued the token with the correct Video SDK key and secret. The guide then asks for three further values to be confirmed, namely the session name, the role claims carried by the token, and the expiration window.

The second issue appears when the user's own video or audio does not start. Here the guide names two checks. One covers access on the device, meaning both the app's runtime permissions and the privacy controls at the operating-system level. The other covers sequence: the calls that start media must be made only after the join has succeeded.

The join links the two problems. Because the guide places the start media calls after join success, those calls have no correct moment to run while the join itself is still failing.